**Five mistakes to catch in a Claude API latency search**

This list is for teams weighing many latency changes on an eval with an approved measuring budget. A configuration means one setting of model, effort and thinking; a combination means a set of other changes switched on together; the second wait is a wait, other than the chosen metric, that may carry a limit.

1. **Dropping a change over noise.** "Dropped" needs a clear finding: the change fails the quality bar or the second-wait limit by more than the noise, or it made its own target measurably worse. Quality within the noise of the bar is "can't tell".

2. **Putting incompatible changes in one combination.** Message threads exclude certain other changes, for example. Changes that cannot run together belong in alternative combinations and never share one.

3. **Carrying one set of effort levels to every Claude model.** When a combination includes per-message effort, reset it on each configuration to the levels that configuration accepts.

4. **Cutting configurations first when money runs short.** The order is the reverse. Changes go first, sparing those with the largest measured effects and any that moved the second wait. Configurations are trimmed only afterward, and the best one for each of the two final results survives.

5. **Hunting for a second result that cannot exist.** The search reports the fastest eligible configuration at no more than today's cost per task, and the fastest within the cost limit. If the cost limit is at or below today's cost, these are one and the same configuration, and the report should state that.